**Q: Which rules apply to an MCP extension no matter how mature it is? Even a rough experimental one?**

SEP-3392 (Extension Lifecycle, created 2026-09-25) sets three obligations that hold at every stage, Experimental included. First, a Model Context Protocol extension MUST stay associated with a Working Group or an Interest Group. Second, the terms of SEP-2133, the earlier extensions SEP, continue to apply for licensing, the contributor license grant, trademark and antitrust. Third, the extension MUST be listed on the extensions page of the MCP website together with its current stage. A Beta extension's listing carries one more item: its intended destination, meaning whether it is headed for Stable or for promotion into the core specification.